Waiting is sometimes the whole fix for a Claude Enterprise MCP tunnel. The tunnel client retries after certain service errors, so you let it make the next attempt and leave its token as it is, because replacing the token has no effect on the problem. The log lines that call for this response are `HTTP 503 Service Unavailable` and `authentication service unavailable`. If the tunnel dates from the research preview, the advice holds from release 3.0.0.